**My QuickDesign radar grades look old. Should I just loop the refresh until they update?**

Don't loop it. `quickdesign meta radar` is the QuickDesign CLI command that grades your Meta ad creatives to show which ads to kill and which to scale. Adding `--compute` re-syncs the data before grading:

```bash
quickdesign meta radar --account act_X --human
quickdesign meta radar --account act_X --compute --human
```

The QuickDesign skill says that when radar numbers, or those from `quickdesign meta report`, look stale, you should run `radar --compute` a single time and then re-read. It warns against running `--compute` repeatedly in a loop, because each run hits the Meta API hard and takes about 30–90 seconds.